A skill is a set of written instructions for Claude. Claude opens those instructions when a job matches the skill. Because a skill consists of written instructions, improving it means changing what they say: you can ask Claude to revise them and then read them again. The Claude Academy course AI Fluency for Scientists (beta) uses this definition in its lesson on testing a skill and making one improvement.